For authenticated Model Context Protocol (MCP) servers, SEP-2567 (created 2026-03-11) recommends that a state handle, the server-minted ID that a model passes between tool calls, only identify the resource. The auth context on the request determines access. Google Doc IDs and GitHub PR numbers follow the same posture. A server that validates `(handle, auth_context)` on every call is unaffected when a handle is exposed.